Some Claude agents need to work with payments yet must never send one. The way to build such an agent is through its tool list: leave out every tool that can move money, and leave the release step to a person. So that Claude can still do its share of the work, provide a tool that requests or queues the payment. That arrangement matches Anthropic's "Payments, account numbers, and financial records" block, a system prompt passage that guides Claude's behavior but enforces nothing on its own.